The service account used while initializing an MCP tunnel on Claude Platform (research preview) is derived from the Workload Identity Federation rule. The setup component, which is the `setup` binary in the `mcp-proxy` image, works it out from that rule. An operator preparing environment variables for `setup init` can therefore leave out `ANTHROPIC_SERVICE_ACCOUNT_ID`.